**`client.beta.organization.rbacRoles` in the Anthropic TypeScript SDK**

`rbacRoles` is a beta resource with two methods for reading an organization's RBAC (role-based access control) roles. `retrieve(rbacRoleID)` calls GET /v1/organizations/rbac_roles/{rbac_role_id} and returns one `BetaRBACRole`; its signature has the role ID and no params object. `list({ ...params })` calls GET /v1/organizations/rbac_roles and returns a `BetaRBACRolesPageCursor`.

```ts
// One role -> BetaRBACRole
await client.beta.organization.rbacRoles.retrieve(rbacRoleID);

// Roles -> BetaRBACRolesPageCursor
await client.beta.organization.rbacRoles.list({ ...params });
```